**We're trimming costs on our Claude agent. If we stop displaying the notes between tool calls, we stop paying for them, right?**

Hiding them saves nothing. Progress updates, the short notes Claude writes between tool calls, are charged as output tokens whether your app renders them or not. The charge covers their full length too, which matters because the text you see in the thinking block is only a summary of the note.

The Messages API setting `thinking.display: "updates"` (beta, sent with `thinking-display-updates-2026-08-18`) fills in the text of those blocks, which are empty by default. An empty or ignored block still stands for a note billed at full length, so decide whether to show updates based on what your users need to see.